**Q: Long chats have become pricier since we left Claude Sonnet 4.5 for Claude Sonnet 5.6. Is old thinking being counted somehow?**

Yes. On Claude Sonnet 5.6, the thinking from earlier turns remains in the context and is billed as input tokens, which is why a long conversation can cost more than it did on Claude Sonnet 4.5, Claude Sonnet 4 or Claude Haiku 4.5. Claude Sonnet 5.6 also has more room than those three models: its context window and its output limit are both larger. When you estimate costs for multi-turn workloads, include the retained thinking in the input total.